A platform engineer named Kwame is drafting a pitch for a new Model Context Protocol community group. A colleague tells him it sounds like a rerun of an existing one, and he wants a past case that shows how such a doubt was resolved.

SEP-1302, the Final proposal created on 2025-08-05 that formalized MCP Working Groups and Interest Groups, recorded exactly that case. The stated motivation for the requested `enterprise` group at times sounded as though it might be just another flavor of `hosting`. The community ultimately settled on a distinction making clear that neither group was a direct subset of the other. Kwame can follow that precedent by stating what his group covers that the existing one does not contain. The SEP, preserved as a historical record, cited this concern as the reason its creation templates asked proposers to flag potential overlap.